In her first week as an HR coordinator at a nonprofit, Lucía cannot find the travel policy. It might be in the wiki, in a shared folder or in someone's notes, and she would like the AI agent to be able to reach those places.

Four plugins in the GitHub repository anthropics/claude-tag-plugins connect @claude (Claude Tag) to documents and knowledge:

- **confluence** covers searching pages, reading, creating and updating content, spaces and comments.
- **google-drive** covers searching, reading, uploading and sharing files, folders, and Docs/Sheets export.
- **notion** covers search, pages, databases, blocks and block children.
- **enterprise-search** covers searching across all connected sources, reading documents and submitting relevance feedback.

When Lucía knows which tool holds a document, that tool's plugin fits. When she does not, enterprise-search is the one that searches across all connected sources.